**Troubleshooting Claude Tag results in a channel**

When Claude Tag's output is not what you expected, the symptom usually points to a cause with a known fix.

**Replies feel thin or generic.**
*Likely cause:* Claude has no access to the tools where your work lives.
*Fix:* Ask whoever manages Claude Tag for the channel to connect those tools to it. Connections appear on the channel's settings page, but only admins and channel managers can add them, so seeing the list does not mean you can extend it. Your own connectors can cover your own requests, where that is available to your organization.

**Claude answers things it should leave alone.**
*Likely cause:* Its job or role in this channel is unclear.
*Fix:* Give it a job in the channel instructions, the rules a person writes for the channel and Claude reads in every new thread.

**The same correction keeps coming up.**
*Likely cause:* Someone said it once in a thread without saying it was for the channel going forward.
*Fix:* Save it to memory, the notes Claude can use in later threads:

```
@Claude remember for this channel: …
```

The same phrase works for preferences and for the reason behind a decision.

**Claude doesn't respond in this channel.**
*Likely cause:* It is not turned on for the channel.
*Fix:* Ask whoever manages Claude Tag to turn it on there.

**Something you need on the settings page is locked.**
*Fix:* Bring it to whoever manages Claude Tag for your channel.